**Code Review analytics: daily cost chart**

The cost card on the Code Review analytics page gained a chart in the Claude Code 2.1.359 release, dated January 5, 2027. The chart plots billed cost per day. Each day's cost is split by what started each review, so the spending is broken down by review trigger as well as by date.